**Our S3 roles have fixed names. Does that change how I read `already_registered` on attach?**

*We've run this setup a while, with roles like `anthropic-efs-ingest`.*

It adds one possible cause. With fixed IAM role names, an `already_registered` failure on the Admin API attach request can also mean that another Anthropic organization has used your AWS account.

In Enterprise Frontier Safeguards (beta), the remedy for Amazon S3 External Storage depends on which field failed. For `transcripts_storage`, contact your Anthropic account team. For `safeguards_storage`, use the activation fix: if another organization has used the account, confirm you deployed the setup file for this bucket and call activate again. If the check still fails, or no other organization has used the account, register a new bucket name with its own key and roles.